**A budget for a model ID that you defined**

You refer to a model by your own ID on a self-hosted Claude Managed Agents server and want a session budget for it. The default prices, Anthropic's list prices at the time of your release, aren't enough for that. The same holds if the budget has to include running time. Either goal calls for one step first, which is to set your own prices on the server.